**Mangled IDs after a spreadsheet import**

An airline's operations developer loads session IDs from a spreadsheet into a transcript fetcher. An import step damaged some values. The fetcher handles "not found" neatly, but these rows crash it with a different status.

The Compliance API session endpoints treat a malformed ID as a faulty request and answer 400 Bad Request, not 404. What counts as well-formed depends on the kind of session:

| Session kind | Runs | ID form |
| --- | --- | --- |
| Local | On users' machines | `clls_` identifier |
| Remote | In the cloud | `cse_` identifier |

A 400 should not be retried as it stands; the request has to be fixed and resent. The developer can recover correct values from the list endpoints, `GET /v1/compliance/apps/sessions/local` and `GET /v1/compliance/apps/sessions/remote`. The 404 messages `Local session not found.` and `Remote session not found.` apply to IDs that are well-formed.